To show how a skill in a large Claude Code plugin states when it applies, the plugin-dev plugin in anthropics/claude-plugins-official provides a sample description that opens: "This skill should be used when deploying to Kubernetes, managing K8s resources, troubleshooting cluster issues, configuring ingress/services, scaling deployments, or working with Kubernetes manifests." That text sits in frontmatter alongside `name: Kubernetes Operations` and `version: 2.0.0`. The file holding it is `skills/kubernetes-ops/SKILL.md`, part of the enterprise-devops sample plugin in the plugin-structure skill's advanced plugin example.